A game studio is building two tools over its design wiki: a quick question box and a longer-running agent that drafts quest outlines. Both need to feed wiki passages to Claude along with their page titles and links. The team hasn't picked a hosting route and wants one that covers both tools.

The passages belong in `search_result` blocks, which pair retrieved text with a source and title. Three platforms accept these blocks through both the Messages API and Managed Agents, on all models: the Claude API, Claude Platform on AWS, and Claude Models on Google Cloud (Anthropic managed).

On any of the three, the question box can call the Messages API with blocks in a user message or tool result. The agent can run on Managed Agents, returning blocks only in tool results with `citations.enabled` set to `true`. Its `agent.message` events won't contain citations.